Someone who wants to understand how AI works and how to work with it, independent of any one product or model, can find that kind of agnostic instruction alongside lessons on using Claude itself. Anthropic built both kinds of material for broad accessibility, with the stated goal of democratizing key information about the technology. The two are offered together in Claude Academy.